A tool for novelists loads an entire book series into one request to check continuity. The developer's size check assumes that about 750k words fit in a million tokens, and after switching to Claude Opus 4.7 it approves manuscripts that turn out to be too large.

The ratio changed with the tokenizer, the component that splits text into tokens. Claude Opus 4.7 introduced the current tokenizer, on which 1M tokens is roughly 555k words or 2.5M Unicode characters. The figure of about 750k words applies to models before Claude Opus 4.7. A 700k-word series would therefore exceed this model's 1M-token context window. The size check should use roughly 555k words or 2.5M characters as its estimate of the full window.